Anything unverified belongs in a pull request's description, alongside behavior changes, wire-level changes, breaks in hand-written API and divergence from other SDKs. The description also explains the problem, the change and the evidence that it works, and names each new public name, parameter and option. Scope is limited to a single logical change, so large features become stacked PRs. Behavior changes are carried to the other SDKs with links to sibling PRs, unless a language-specific reason is given. `CLAUDE.md` in anthropic-sdk-typescript sets these expectations.